The CKEditor plugin for Claude, according to its marketplace listing, provides guidance for setting up the CKEditor 5 rich-text editor both in vanilla JavaScript (code that uses no framework) and in popular frameworks. Six frameworks are named in the listing: React, Vue, Angular, Next.js, Nuxt and Svelte. The listing adds "and more", so those six are not presented as the complete set.